A request that forbids a Claude Managed Agents (beta) dynamic workflow from defining its own agents, while listing none for it to use, comes back as a 400. A dynamic workflow is a program that runs many agents in phases. This member of a `multiagent_20261001` block (a type Amazon Bedrock doesn't take) triggers the error:

```text
workflows: {"type": "enabled", "inline_agents": {"type": "disabled"}}
```

Add at least one agent to `workflows.predefined_agents`, or restore the default `{"type": "enabled"}` on the setting responsible, `workflows.inline_agents`.